A user asks a question while a job on another system is still going, and `claude-sonnet-5-5` replies and finishes its turn without calling any tool. With async tools on the Messages API (Claude Opus 4.8 and newer), this is allowed and doesn't end the work. Claude can speak and stop whenever it has an answer or a report, even though a call that was answered with a running result remains open. Don't exit the tool loop at `end_turn` here. Nothing obliges Claude to call the wait tool (`wait_20261101`), which is meant for moments when it has nothing else to do or say.